**Tool search tool**

The tool search tool (`tool_search`) lets Claude work with thousands of tools by discovering them and loading them on demand. In the Claude API it belongs to the server tools, the group that runs on Anthropic's infrastructure. Your application therefore needs no handler code for the tool search tool itself.